**Multi-select dropdowns in Claude Sheets**

Multi-select dropdowns, which would let one cell hold several choices from a list, are not available yet in Claude Sheets. Claude Sheets is the spreadsheet built into Claude, offered in beta on Pro, Max, Ultra, Team, and Enterprise plans. Dropdowns themselves are supported: right-click a cell, select "Insert," then select "Dropdown," or ask Claude to add one. The multi-select kind is one of the current limitations of the beta.